Kwame, a high school teacher, subscribed to a paid Claude plan on a Sunday and expected his week to roll over every Sunday. When it didn't, he tried holding off his first message to shift the cycle toward his lesson-planning day. Neither the signup date nor the first message moves it. Claude's weekly limits reset at a fixed time each week that is assigned to the account. The reset day and time stay the same no matter when he starts using Claude or when the subscription began, and each cycle brings the full weekly allowance. This differs from the five-hour limit, whose period does start with the first message. Kwame can look up his next reset time in Settings > Usage and plan heavier work around it.